**Tool-related blocks in beta replies: a short lecture for C# developers**

A reply from `client.Beta.Messages.Create` in the Anthropic C# SDK is a list of `BetaContentBlock` values. Each value holds one of 18 variants, selected with a `TryPick*` method, and many of them concern tools.

Start with the `ToolUse` variant, which carries a tool call. Its arguments do not arrive as a typed object. `BetaToolUseBlock.Input` is an `IReadOnlyDictionary<string, JsonElement>`, so reading an argument takes a key lookup followed by an extractor:

```csharp
if (block.TryPickToolUse(out BetaToolUseBlock? tu))
{
    int a = tu.Input["a"].GetInt32();
    string s = tu.Input["name"].GetString()!;
}
```

Next come the results. Outside MCP there are seven such variants. Two name the web (`WebSearchToolResult`, `WebFetchToolResult`), three name code execution (`CodeExecutionToolResult`, `BashCodeExecutionToolResult`, `TextEditorCodeExecutionToolResult`), and the last two are `AdvisorToolResult` and `ToolSearchToolResult`. MCP has a trio of its own: `McpToolUse`, `McpToolResult` and `McpToolListing`.

Tool code also exposes the uneven naming of `Anthropic.Models.Beta.Messages` in Anthropic 13.1.0. `BetaToolUseBlock` is prefixed, like `BetaMessage`, `BetaUserMessageParam` and every block param type. The helper union `Tool` is not, and neither are `ContentBlock`, `MessageCreateParams`, `MessageCountTokensParams`, `Speed`, `Display` and `Effort`. Response blocks remain `BetaContentBlock` despite the unprefixed helper.

Finally, a block that is sent back in a later request has to change type. A `BetaContentBlock` cannot be assigned to a `BetaContentBlockParam`, and C# offers no `.ToParam()` method. The param constructor accepts the block's JSON instead:

```csharp
var param = new BetaContentBlockParam(block.Json);
```